Scaling containers, managing their lifecycle and orchestrating work are handled by Anthropic when Claude Managed Agents runs containers in Anthropic's infrastructure. What the developer provides is the configuration those containers start from. Because a charting workload and a web development workload usually want different package sets, that configuration can be written separately for each use case and then used again for later sessions. Such a reusable configuration template is called an environment.